Someone at a translation bureau pastes a fresh Google access token into a shared note each morning so that Claude can read glossary files in Cloud Storage. When that person is away, the job stops.

The Claude Tag API (beta, Claude Enterprise organizations only) removes the chore. Add a credential of type `gcp_service_account_key` to a Claude Tag Bundle, and Claude Tag gets the access token from Google itself and adds it to Claude's request. Two fields in `auth` are required: `key`, the text of the Google Cloud service account's JSON key file as one string, which is secret, and `scope`, one or more OAuth scopes separated by spaces.

```python
from pathlib import Path

auth = {
    "type": "gcp_service_account_key",
    "key": Path("service-account-key.json").read_text(),
    "scope": "https://www.googleapis.com/auth/devstorage.read_only",
}
```

This Python dictionary is passed as `auth` when the credential is created.